**Q: For MCP URL elicitation, whose job are logging and timeouts, the client's or the server's?**

They belong to both. For URL mode elicitation, where the server sends the user to a URL in the browser, Model Context Protocol proposal SEP-1036 (created 2025-07-22, status Final) says that both parties should log security events for audit purposes, implement timeout mechanisms for elicitation requests, and provide clear error messages for security failures. These three items are worded as "should", unlike the separate "must" lists for clients and servers. Timeouts fit the nature of these flows, which can take minutes or more and may never complete if the user abandons them. Later protocol changes appear in the current MCP specification, not in SEP-1036.